**Turning meaning into numbers**

To work mathematically with what a sentence means, a computer needs that meaning expressed as numbers. "That movie wasn't great" and even a string like "abcd" can each be converted into a list of numeric values. The numerical form that captures the meaning of a piece of text is called a text embedding. The Claude Academy course "Building with the Claude API" introduces it as the tool behind semantic search in retrieval-augmented generation (RAG) pipelines.